Checking a batch of hard questions one after another, Wen finds that her working context fills up with tool output long before she reaches the last one. She is verifying answers for a messaging-workspace connector and needs to finish all of them.

The MCP Server Evaluation Guide in Anthropic's mcp-builder skill addresses this in its verification process, where the author solves every evaluation task with the MCP server's tools. It says to parallelize solving the tasks to avoid running out of context. The results are then gathered together: accumulate all the answers first, and make changes to the evaluation file at the end. For Wen, that means splitting the questions into parallel efforts, collecting every confirmed answer, and editing the XML file once after everything is solved rather than after each question.